**Decision guide: improving an incident review workflow in Claude Cowork**

After Claude Cowork has drafted a first customer-facing incident review, the next step depends on what is missing.

**You need an internal version as well as the customer one.** Extend the prompt rather than running a second task. Adding "write an internal appendix with the suspect deploys; keep the customer doc to impact and remediation" yields both from a single run.

**You want the draft to resemble your best earlier work.** Supply an example. A past review you were proud of, dropped into the working folder, gives Claude a structure and a brand-appropriate apology tone to match.

**You keep repeating the same instructions.** Make a skill, which stores your standards for future runs. Tell Claude your rules, for instance your tone guide and SLA-credit language, then say "Make what we've done in this task so far into a skill called /incident-review." Look the skill over afterward and save it if Claude has not done so.

**You want the draft waiting before anyone requests it.** Use a scheduled task, created by asking Claude or from Scheduled in the sidebar. A suitable request is:

```
Set up a scheduled task for every weekday at 9am: check for any #inc- channel marked resolved in the last 24 hours, run /incident-review on it, and write the draft to Support/Incidents/<incident-id>/customer-review.md.
```

That request runs `/incident-review`, so create the skill first. If the target folder is on your computer, the machine must stay on and awake with the Claude desktop app open.